The detectability rule in eval hill-climbing, where a Claude-powered app is changed and rerun against a fixed eval each round, says a round goes only to a change whose effect the eval can see. It binds proposals from the analyzer subagent, which reads train transcripts, and changes written directly without it. One exception applies: a fix the user asked for by name is still run. If that fix is expected to land inside the noise floor, the range where chance dominates the score, the round's status message says so.